**Q: Our team runs Claude Code in the terminal through Amazon Bedrock. I assumed Code Mode wouldn't work for us because we go through a cloud provider. Is that right?**

No, Bedrock is covered. Claude Code 2.1.331, released November 23, 2026, added Code Mode support in terminal sessions on four cloud platforms: Amazon Bedrock, Google Cloud's Agent Platform, Microsoft Foundry and Claude Platform on AWS. The addition was specifically for terminal sessions on those platforms.

Find out which Claude Code version you have installed with:

```
claude --version
```

If the number is lower than 2.1.331, your installation predates this support for Code Mode on Bedrock.